**I'm porting a Messages API bot to Claude Managed Agents. The old code ran with thinking disabled for speed. How do I carry that over?**

That setting has no equivalent in Managed Agents, where thinking is always on. The control to use instead is effort: lower the effort on the agent's model to get faster or cheaper responses. Lower effort still lets Claude think about the rare hard request.

Turning thinking off entirely is a Messages API feature, and only select models support it. There you set `thinking.type` to the value that the model accepts, such as `"disabled"` for Claude Haiku 5.5 or `"between_tools"` for Claude Sonnet 5.5, both at `high` effort or lower. If the bot must answer with no up-front reasoning, it has to stay on the Messages API.